**I'm new to evaluating AI models for finance work. Lots of them claim to handle tasks with many steps, so what did users say sets Claude Fable 5 apart?**

For one customer quoted on Anthropic's Claude for financial services page, the distinguishing point was smoothness rather than bare capability. It said what stood out about Claude Fable 5 "isn't just that it can execute multi-step workflows, but how little friction there is along the way." The same customer made a comparative claim too: set against other models, Claude Fable 5 showed "an emergent ability to pull complex data and perform with an efficiency that wasn't previously possible." Both observations, low friction in multi-step workflows and efficient retrieval of complex data, are that customer's assessment.